**`isError` / `is_error` for unsupported input**

`isError: true` in TypeScript, or `"is_error": True` in Python, marks a Claude Agent SDK custom tool result as a failed call. A handler can return it with a descriptive text message when it receives input it doesn't support, so Claude can tell the user what went wrong rather than treating the failure as a normal result. In this Python unit converter, `fn` is empty when no conversion exists for the requested pair.

```python
if not fn:
    return {
        "content": [
            {
                "type": "text",
                "text": f"Unsupported conversion: {args['from_unit']} to {args['to_unit']}",
            }
        ],
        "is_error": True,
    }
```